People already working in Claude Desktop can continue through an outage of their organization's configuration endpoint, up to the moment they relaunch the app. The running app retries in the background of its existing session and keeps the configuration it fetched earlier in memory. That complete copy isn't stored for the following launch, which is why a relaunch ends the protection. One exception to note is that crash-reporting files written by the app may contain values from it. The copy in question is the response from the bootstrap server, the HTTPS endpoint set in `bootstrapUrl`.